Eight of Claude Fable 5.2's 463 attempts at `high` effort were truncated and scored as failures in Anthropic's SWE-bench Pro coding runs, while none of its `low` attempts were. Claude Opus 5.5 had 2 attempts truncated, both at `xhigh`, with every other effort setting untouched. Claude Sonnet 5.5 was never truncated at either `medium` or `high`. The limit responsible was identical for the three models: a cap of 16,384 tokens per turn.